A build engineer stripped his scripted Claude Code job down with `--bare`, the flag that skips hooks, skills, MCP servers, and `CLAUDE.md` files from the repo and home directory. Now the job lacks a house rule and a server that it really needs, and the end-of-run check he put in a settings file never fires.

Three Claude Code flags explicitly pass in what a scripted run does need: `--append-system-prompt`, `--mcp-config`, and `--settings`. He can use them to supply the house rule, the MCP server configuration, and the settings for this job.

The silent check has a different cause. It is a hook, meaning an instruction that Claude Code applies itself, and hooks passed with `--settings` don't run under `--bare`. A run that needs those hooks shouldn't use `--bare`, so he removes that flag from this job.